**Q: I thought Ctrl+T in Claude Code showed my background tasks, but I get some checklist instead. Is my config broken?**

Your config is fine. In Claude Code, Ctrl+T is the default key for the `app:toggleTodos` action, which shows or hides Claude's to-do checklist. That checklist is a different thing from the background-task view, which is what `/tasks` is for.

`app:toggleTodos` belongs to the `Global` keybinding context, the one that applies everywhere in the app. To toggle the checklist with another key, map that keystroke to `app:toggleTodos` in a `Global` block of `~/.claude/keybindings.json`. Running `/keybindings` creates or opens that file.